Rui runs operations for a publishing house and owns its Enterprise plan organization. Editors have installed assorted add-ons in Claude Desktop, and he wants all of them off. His plan was to visit each desk, remove them by hand and hope that nobody adds them back.

One choice replaces the desk visits. In Organization settings > Plugins > Connectors, Rui selects "Block all desktop extensions." Extensions that are already installed stop working, and nobody can install any. The control is in beta, needs no MDM tool, and requires Claude Desktop 4.29.0 or later.

It follows the account, so it has no effect when an editor uses a personal account. A computer whose own policy sets the matching key follows that policy instead, even when the policy is less strict.